**Q:** I imported `github.com/anthropics/anthropic-sdk-go/v2` and went looking for the helper that builds runner tools under `anthropic.`, but I can't find it. What am I missing?

**A:** A second import. The beta tool runner in the Anthropic Go SDK draws on two packages:

```go
import (
    "github.com/anthropics/anthropic-sdk-go/v2"
    "github.com/anthropics/anthropic-sdk-go/v2/toolrunner"
)
```

The first path ends in `v2`, but its package name is `anthropic`. It supplies types such as `anthropic.BetaTool`, `anthropic.BetaToolRunnerParams` and `anthropic.BetaMessageNewParams`. The second path is the `toolrunner` package, and that is where the helper you want lives: `toolrunner.NewBetaToolFromJSONSchema`, which turns a name, a description and a handler function into a tool for Claude. Both paths include the `/v2` segment, so keep it in each. Your handlers also take a `context.Context`, so import `context` from the standard library.